Before planning to mount uploaded files in a Claude agent session, confirm which platform the project uses. One of the four supported platforms lists only the Messages API for stored files, Available on all models, and shows nothing for Managed Agents. That platform is Microsoft Foundry (hosted on Anthropic), and the feature in question is the Files API, which stores uploads for reuse by `file_id`.